Autocomplete is not helping a Go developer at a courier-dispatch company. Directly under the client's organization object there is an entry for machine accounts, but nothing for trusted identity providers or the rules that use them.

They sit one level deeper. Claude Platform's SDKs put the Workload Identity Federation (WIF) issuers and rules of the Admin API under a `federation` namespace. An issuer registers an OIDC identity provider, and a rule binds an issuer to a service account. In Go and C#, the accessors are `client.Organization.Federation.Issuers` and `client.Organization.Federation.Rules`. Java and Rust chain method calls: `client.organization().federation().issuers()` and `client.organization().federation().rules()`. PHP writes `$client->organization->federation->issuers` and `$client->organization->federation->rules`. Python has `client.organization.federation.issuers` and `client.organization.federation.rules`.

Service accounts stay outside that namespace, at `client.Organization.ServiceAccounts` in Go. Calls through any of these accessors need an OAuth token with the `org:admin` scope.